Pipeline, candidate profiles, open roles and applications are the kinds of applicant tracking system (ATS) data named in the Claude marketplace entry for Ashby. That entry promises "instant access" to this data for a user who connects Ashby to Claude, and it presents the four items as examples of what is included.